While testing her editor plugin against an unfamiliar server, Farah sees a tool whose picture address begins with `file:`. Another address looks normal but bounces her fetch to a different host. Her plugin currently follows both without complaint.

The Model Context Protocol (MCP) specification, version 2026-07-28, has rules for this case. Servers describe pictures through the `icons` property, where each `Icon` gives a URI in `src`. A client has to ensure that this URI is either HTTPS or `data:`. Clients MUST reject icon URIs that use unsafe schemes and redirects, such as `javascript:`, `file:`, `ftp:`, `ws:` or local app URI schemes. They must also disallow scheme changes and redirects to hosts on different origins.

Farah's fix has two parts: check the scheme before fetching, which rejects the `file:` address, and refuse any redirect that changes scheme or origin, which stops the second one.